Fatima, a product manager who codes a little, has run the company-briefing exercise several times. She is curious how the same request comes out on another Claude model, and she assumes this means rewriting the agent.

It takes one setting. The guided demo of Anthropic's Agent SDK workshop is a Python agent built on the Claude Agent SDK, and its options start with `model="claude-sonnet-4-6"`. To try a different model, she changes the demo's `MODEL` setting and re-runs the demo from the repo root:

```python
MODEL = "claude-opus-4-6"
```

```bash
./workshop demo
```

Pressing Enter at the prompt uses the default request, a briefing on the fictional Tinplate Merchant Systems, so Fatima can set the `claude-opus-4-6` result beside her earlier `claude-sonnet-4-6` one. The researcher sub-agent, a worker the main agent delegates to when `ENABLE_SUBAGENTS = True`, names its own model, `haiku`, in its `AgentDefinition`.